`teammateMode` is the Claude Code setting that chooses how agent team teammates display. It can go in any settings file: user, project, local or managed. A key with a similar name, `teammateDefaultModel`, is no longer available. It was a global config key, the group that Claude Code keeps in `~/.claude.json`, and it was removed in Claude Code v2.1.234.